`directory@anthropic.com` is the address to contact when a published Claude connector listing needs to move from another sign-in method to Anthropic-held client credentials (`oauth_anthropic_creds`), the type in which Anthropic holds an OAuth client that the developer created. The email gives the listing's name and its exact server URLs. It must not contain the client secret. After Anthropic confirms, the developer saves the change in the developer portal.